If a Rust program reports fewer organization members than expected from the Claude Admin API, check how the list call ends. An expression such as `client.beta().organization().users().list(UserListParams::new().limit(10))` followed by `.await` returns a single page, so members on later pages are absent. Ending the call with `.auto_pager()` makes the SDK move through every page automatically. The project must also have the Admin API turned on, which is done by running `cargo add anthropic --features admin`.